**`events`: the top-level key of a SendEvents body**

`events` is the array that holds what a client sends to a session in Claude Managed Agents, a beta API that uses the `anthropic-beta: managed-agents-2026-04-01` header. Each entry is an event object with its own `type`. For a user message, the type is `user.message` and the words sit in a `content` array as a `text` block:

```json
{
  "events": [
    {
      "type": "user.message",
      "content": [{ "type": "text", "text": "Hello" }]
    }
  ]
}
```

The request with this body is named SendEvents. Python and TypeScript expose event sending as `client.beta.sessions.events.send`.